**Q: How can I verify that a particular Claude Managed Agents session really is tied to US inference?**

Read `session.agent.model.inference_geo`. A session snapshots the agent's config when it is created, so the agent's geography pin appears on the session object. For a pinned agent, that value confirms which geography the session's turns are bound to, independent of what the workspace's `default_inference_geo` is today.

In Python (`anthropic>=0.121.0`), with an existing agent and environment:

```python
import anthropic

client = anthropic.Anthropic()

session = client.beta.sessions.create(
    agent=researcher.id,
    environment_id=env.id,
    title="Records question, US-pinned",
    betas=["managed-agents-2026-04-01"],
)
print("session pin:", session.agent.model.inference_geo)
```

Here `researcher` is an agent created with `"inference_geo": "us"` in its `model` config, and `env` is a Managed Agents environment.